The Claude Console is Anthropic's developer platform. It provides two things to developers: API keys, and access to Claude models for building applications and integrations. The Console is a separate product from Claude paid plans, which are subscriptions for using Claude on the web, desktop, and mobile, and API usage is billed apart from those subscriptions.